**Q: Besides outright false statements, what can be wrong with an AI's summary of regulations? I'm decent at spotting errors but suspect I'm missing subtler stuff.**

Claude Academy's AI Fluency for Small Businesses course points to gaps as well as weak content. Start by noting missing perspectives. Its example is whether the response addressed how the regulation affects businesses of your size specifically.

Then flag information that shows any of three problems:

- it seems outdated
- it is overly general
- it conflates rules from different jurisdictions

The last one means rules from separate places or levels of government are blended together as if they were one set. These checks belong to Discernment, the course's name for judging what the AI returned.